**Q: A member of our Claude Enterprise org shared a plugin she made with some colleagues. I was going to send a `DELETE` to the shares endpoint of the Plugins API to undo one of those. What's the path?**

No such path exists, because the shares resource is read-only. A share records that a member has given someone access to a plugin the member owns, and the Plugins API has exactly one endpoint for shares:

```
GET /v1/organizations/plugins/{plugin_id}/shares
```

This call tells you who the member has shared their own plugin with. The resource has no `POST` or `DELETE` endpoint, so it can't add or remove a share. The `GET` accepts an Enterprise Admin API key with the `read:plugins` scope.